Splitting revenue by product and by region requires the Revenue Model tab of the Task 2 financial model, which holds both breakdowns. The product breakdown produces chart_03 and the geography breakdown produces chart_04, two of the charts that must be present in the report. Overall revenue growth, shown in chart_02, needs only the Revenue row on the Income Statement tab. These tab assignments are part of Task 4 of the initiating-coverage skill, an equity-research skill in `anthropics/financial-services`.